**Troubleshooting: 400 Error When Continuing a Long Claude Response**

*Symptom.* A Python script calls `client.messages.create` from the `anthropic` SDK to continue a response that hit its `max_tokens` limit, and the Claude API returns a 400. The `messages` list looks like this:

```python
messages=[
    {"role": "user", "content": prompt},
    {"role": "assistant", "content": message.content[0].text},
]
```

*Cause.* The request ends with an assistant message. That shape, known as assistant prefill, hands Claude its own partial answer to extend. Claude Opus 5.5, Claude Sonnet 5.5, Claude Fable 5.1 and Claude Haiku 5.5 all refuse a request that finishes on the assistant role. Only the legacy Claude Haiku 4.5 (`claude-haiku-4-5`) accepts it, so the error often surfaces when a script written for that model is pointed at a current one.

*First fix: avoid the cutoff.* Check whether `max_tokens` is still set to a small value such as 4096, the figure used in the May 8, 2024 Claude Cookbook notebook on this technique. Current models take far larger values, up to 128K output tokens, and a single request is usually enough for a long response. The models overview covers output limits.

*Second fix: continue with a user turn.* If the output on a current model is still truncated, end the conversation with a new user message asking for the rest:

```python
messages=[
    {"role": "user", "content": prompt},
    {"role": "assistant", "content": message.content[0].text},
    {"role": "user", "content": "Continue exactly where you left off."},
]
```

The last message now has the user role, so the request no longer has the shape that current models reject.